**Q: Which systems should I hook up to Claude Cowork for a headcount tie-out? And does connecting one give Claude the run of everything?**

You add a connector for each tool you want Claude to use, and you control the permissions and access. Claude Academy's headcount reconciliation workflow for Claude Cowork names three:

- **Gusto** pulls the active roster by cost center, employment type and start date.
- **NetSuite** reads payroll postings to the general ledger (GL) by cost center for the period.
- **Google Drive** is optional and reads the approved headcount plan from the FP&A (financial planning and analysis) planning folder.

Gusto supplies the HR side, NetSuite the ledger side, and Google Drive the budget if your plan lives there.